**Checklist before uploading a custom Agent Skill to the Claude API**

Run through these checks on the Skill bundle, which is the directory that holds `SKILL.md` and any supporting scripts or resources.

1. **Measure the unpacked size.** The upload limit is 30 MB. It counts all files together in uncompressed form, so a small zip archive can still exceed it.
2. **Check `name` in the YAML frontmatter.** It needs 64 characters or fewer, drawn only from lowercase letters, numbers and hyphens. It must not include XML tags, `anthropic` or `claude`, the last two being reserved words.
3. **Check `description`.** It must have content, stay within 1,024 characters, and hold no XML tags.
4. **Choose a name you can keep.** Each later version's `SKILL.md` must carry the same `name` as the existing Skill.
5. **Keep the complete directory.** Later versions are whole snapshots, not deltas. Each update uploads the full file set again, and an omitted file is not carried over.

Once the bundle passes, create the Skill with the Python SDK. This example uploads a discounted cash flow (DCF) analysis Skill:

```python
import anthropic
from anthropic.lib import files_from_dir

client = anthropic.Anthropic()

dcf_skill = client.skills.create(
    files=files_from_dir("/path/to/dcf_skill"),
)
print(dcf_skill.id)
```

Save the printed value. Messages API requests refer to the Skill by passing `dcf_skill.id` as `skill_id` in a `container` entry whose `type` is `custom`, and those requests also need the code execution tool. The uploaded Skill is accessible to the entire workspace rather than to a single user or session.